`client.organization.external_keys` manages an organization's external keys in the Anthropic Python SDK. `create(**params)` posts to /v1/organizations/external_keys, `retrieve(external_key_id)` sends GET to /v1/organizations/external_keys/{external_key_id}, and `update(external_key_id, **params)` posts to that ID path; each returns an `ExternalKey`. `list(**params)` sends GET to /v1/organizations/external_keys and returns `SyncPageCursor[ExternalKey]`. `delete(external_key_id)` sends DELETE to the ID path and returns `ExternalKeyDeleteResponse`. In the code, `client` is the SDK client and `params` holds request parameters.

```python
key = client.organization.external_keys.create(**params)
key = client.organization.external_keys.retrieve(external_key_id)
key = client.organization.external_keys.update(external_key_id, **params)
page = client.organization.external_keys.list(**params)
gone = client.organization.external_keys.delete(external_key_id)
```